Devon manages eight salespeople at a software reseller. On Tuesdays he reviews the whole team's open deals, and on Wednesdays he sits down with each person individually. Two skills in Anthropic's knowledge-work-plugins sales plugin are meant for sales leaders, and they fit those two meetings.

`team-pipeline` gives a leader a view of the team's pipeline, its open deals, broken down by rep and by stage. It includes at-risk deals and coaching moments, which suits the Tuesday review.

`rep-context` prepares a leader for a 1:1 with a single rep. It covers that rep's pipeline, their recent activity and where they may need help, which is what Devon wants in hand on Wednesday.

He can run either skill by making a matching request or by calling it directly by name.